**I grabbed the Component View React example from the Zoom plugin. Is it basically a finished meeting screen I can ship?**

No. The file, `component-view-react.md`, is one of the Meeting SDK for Web examples in the Zoom plugin, a Claude plugin for planning, building and debugging Zoom integrations that sits in the partner-built section of Anthropic's knowledge-work-plugins GitHub repository. It describes itself as a minimal "get it to join" shape for Component View, the embeddable way of showing a Zoom meeting, in a React app. Its stated purpose is to serve as a starting point, and it expects you to add more layout, state and event handling afterward. For the full integration and event patterns, the example sends readers on to `../component-view/SKILL.md`.